**Streaming idle watchdog**

The streaming idle watchdog in Claude Code aborts and retries when a response stream produces no events for 5 minutes. Version 2.1.196 (June 29, 2026) turned it on by default for all providers. It could be disabled by setting this environment variable:

```
CLAUDE_ENABLE_STREAM_WATCHDOG=0
```